Claude sees only the final output of its script, and sees it only after all code execution is done. Before that point, the Python that Claude wrote runs in a sandboxed container, stops each time it calls one of the developer's tools as a function, and causes the Claude API to return a `tool_use` block. Supplying the tool result lets the script continue. This write, run, pause, answer, resume and finish sequence describes programmatic tool calling, which depends on code execution tool version `code_execution_20260120` or newer.